**Q: We use Claude on more than one platform. Are any reasons for a permanent 404 on a flagged message common to all of them?**

Yes. On Claude Platform, Claude Platform on AWS, and Claude Models on Google Cloud (Anthropic managed), a Safety Cases API request to read a flagged message can return a lasting 404 in these cases:

* The message has expired.
* The message is no longer flagged.
* None of your Safety Cases lists the message.

Each platform has further possible causes beyond these shared ones. Before you treat a 404 as lasting, check the request against the limits on message reads and try again later, because the error can be temporary. If the message is still unreadable, investigate it another way.